**What can the first message after the compaction boundary be?**

*Experienced with the Messages format, new to this beta. The summarized part ends on a `user` message. My tail begins with either another `user` message or a system note. Both okay?*

Neither works. Under on-demand compaction on the Claude API (beta `compact-2026-09-04`), the first kept message must not be one the API would merge into the last summarized message. Two kinds get merged: a message with the same role as that last summarized one, and any `role: "system"` message. With a summarized part ending on `user`, the tail therefore has to open with an `assistant` message. Building the compaction request from exactly the `messages` of a request you already sent is how you land on such a boundary.